Designers at Chloe's company ask a coding session for one fix, walk away, and sometimes return the next day. She wants the machines freed in the meantime without ending anyone's conversation.

For on-demand runners in Claude Code self-hosted environments (public beta on Team and Enterprise plans), the flag is `--release-idle-session-min`. Her `spawn-runner` hook, the script that starts one runner per session, should pass it to every runner it starts:

```bash
--release-idle-session-min 30
```

With that example value, the runner releases its session after 30 idle minutes and then exits 0. The session resumes when its user sends their next message. Chloe should warn her colleagues about one loss: work the session hadn't pushed is gone after a release. For a session that left processes running, a session can be held.